To try having Claude Code react to events from Model Context Protocol (MCP) servers, a user on a Pro, Max or Ultra plan needs three things. The first is Claude Code v2.1.345 or later, the second is a local terminal to start it in, and the third is an environment variable set at startup. That setting, which opts the user in to the MCP events beta announced on December 15, 2026, is:

```
CLAUDE_CODE_EXPERIMENTAL_MCP_EVENTS=1
```